# Questions and Answers: Marketplace Setup for the Hello World Zoom App

These answers follow the quick start in the zoom-apps-sdk skill of the Zoom plugin, a Claude plugin in the anthropics/knowledge-work-plugins repository. The quick start's Hello World Zoom App has an Express backend that is exposed during local development through an ngrok tunnel with an https address.

**What goes on the Feature tab?**
Under Zoom App on the Feature tab of your app in the Zoom Marketplace, three fields are filled in. If ngrok's address were the placeholder `https://abc123.ngrok.io`, that exact address would be the Home URL, `https://abc123.ngrok.io/auth` would be the Redirect URL, and the Domain Allow List would contain `abc123.ngrok.io`, the hostname with no `https://` in front of it.

**Which scope is added?**
The quick start adds `zoomapp:inmeeting`. It is entered on the app's Scopes tab in the Zoom Marketplace.

**How is the app opened for a local test?**
The test runs from the Zoom client. The app's name appears in the client sidebar, and clicking that name opens it. When the frontend runs outside Zoom, it shows the message "Not running inside Zoom client." with an Install App link.

**What can be added after the app works?**
Three follow-ups are suggested. In-Client OAuth can be added for seamless re-authorization. The Layers API can be added for immersive experiences. The security headers should be reviewed for Marketplace approval; the sample `server.js` already sets four OWASP security headers (`Strict-Transport-Security`, `X-Content-Type-Options`, `Content-Security-Policy` and `Referrer-Policy`), which its comment marks as required for Marketplace approval.